**Q: Our team is experienced, yet our Claude prompts keep passing our own checks and then failing with real users. Why does this keep happening?**

You are likely caught in a very common trap for engineers: testing a prompt once, or only a few times with a tweak for a corner case or two. It is natural to write a prompt for a serious application and not test it thoroughly enough. The cause lies in how developers pick test inputs. You tend to try inputs that seem obvious to you, while real users interact with the prompt in ways you never anticipated. Systematic evaluation, which scores the prompt across a wide range of scenarios, is the way out.